**I'm worried an SEO audit will hand me one giant undifferentiated to-do list. Does the marketing plugin's version do that?**

No. The `/seo-audit` skill in Anthropic's marketing plugin produces a prioritized action plan split into two categories. Quick Wins are labeled "do this week": actions that take under 2 hours and have immediate impact, such as fixing title tags, adding meta descriptions, fixing broken links and adding alt text. Strategic Investments are labeled "plan for this quarter". They require more effort but drive long-term growth, and the skill's examples are building a topic cluster, creating a pillar page, launching a link-building campaign and overhauling site structure.